**Q: I'm new to the Python Agent SDK and building a small UI. When Claude needs to ask my user something partway through a task, what does the request look like, and how much should my layout fit?**

The built-in `AskUserQuestion` tool asks the user clarifying questions during execution. Its `questions` input is a list of 1-4 questions. Each has a `question` string with the complete text, a `header` that is a very short label displayed as a chip or tag (max 12 characters), an `options` list with 2-4 choices, and a `multiSelect` boolean that allows multiple selections when true.

```python
{
    "questions": [
        {
            "question": "Which checks should run?",
            "header": "Checks",
            "options": [
                {"label": "Lint", "description": "Check code style"},
                {"label": "Tests", "description": "Run the test suite"},
            ],
            "multiSelect": True,
        }
    ]
}
```